The Claude brand became the common name for Anthropic's developer offerings on September 16, 2025. Anthropic Console at console.anthropic.com became Claude Console at platform.claude.com. Anthropic Docs at docs.anthropic.com became Claude Docs at docs.claude.com. Anthropic Help Center at support.anthropic.com became Claude Help Center at support.claude.com. The Claude Console was to stay reachable at both of its URLs until January 12, 2026, after which console.anthropic.com would redirect automatically to platform.claude.com.